`permission_policy` is a setting on each tool in Claude Managed Agents (beta) that determines whether the server allows a call (`always_allow`), holds it for your approval (`always_ask`), or evaluates it (`auto`). The recommended value for most tools is `auto`. Choose `always_ask` when you cannot undo the tool's changes outside the sandbox, or when relayed end-user text or text in a tool result should not be enough to make it run. This Python entry from the agent toolset's `configs` sets a policy:

```python
{
    "name": "write",
    "enabled": True,
    "permission_policy": {"type": "auto"},
}
```